**Q: My helper functions treat every Claude reply as one string of text, and that has been fine for plain chat. Can I keep them as they are when I add tools?**

They need updating first. In tool-enabled conversations, a single response from Claude can contain multiple blocks, including both text blocks and tool use blocks (Claude's requests to run a function). Helpers that assume plain text can't represent that properly. Before you implement the loop that handles repeated tool calls, change your message-appending helpers to handle full message objects and lists of blocks, have your chat function accept a list of tools and return the whole message, and add a small helper that pulls out the text when you need to display it.